**Q: Can I count subagents in a multiagent Managed Agents session by counting "thread created" webhooks?**

That count can come out too high. In a multiagent Claude Managed Agents session, the webhook `session.thread_created` has two triggers. The first is the one you expect: the coordinator opened a new thread for a subagent. The second is that the session's advisor is being consulted. For a session with an advisor, some `session.thread_created` events therefore reflect advisor consultations and not new subagent threads.

Delivery behavior also works against a raw tally. The same event can arrive more than once, so dedupe on the top-level `id`, and an event is dropped after its last delivery attempt fails. Webhooks are not a durable log, so reconcile by listing or fetching the resource when exact tracking matters.